`forward-proxy-ca.crt` is the file that carries your forward proxy's certificate authority (CA) certificate into the MCP tunnel images that you build for Claude Enterprise. Save it in PEM format in an empty directory. The file must hold only that certificate: include no private key, and include no other CA.